**Web search in Claude Tag**

Web search in Claude Tag runs on Anthropic's servers. It sits outside the network layers that govern requests from Claude Tag's sandbox: connection rules, domain entries and environment settings. As a result, Claude Tag can quote a page that it can't open with a network request of its own. Claude Tag is Claude working in a team's Slack channels, and it is available on Team and Enterprise plans.